# Code review: when to append Claude's response in an async tool loop

The change under review is a Python SDK loop for async tools on the Claude Messages API. Slow tools run in the background, and the loop may *hold* a `wait` call, leaving it unanswered until background work finishes. The submitted version stores every response as it arrives:

```python
response = client.messages.create(
    model="claude-opus-5-6",
    max_tokens=1024,
    tools=tools,
    messages=messages,
)
messages.append({"role": "assistant", "content": response.content})
```

**Comment 1: the append comes too early.** An error during a hold would leave a `wait` call in the history with no answer. Store a response only once each of its calls has a result. That means holding first, building all the results, and then storing the response and the results together.

**Comment 2: nothing checks `stop_reason`.** Only `tool_use` and `end_turn` let the loop proceed. Any other value, such as `max_tokens`, ends it, and that response stays out of `messages`:

```python
if response.stop_reason not in ("tool_use", "end_turn"):
    print(f"Claude stopped early: {response.stop_reason}")
    return
```

**Comment 3: route all writes through two helpers.** `last_results` maps each `tool_use_id` to its newest result since the last stored response.

```python
last_results: dict[str, ToolResultBlockParam] = {}


def add_response(content: list[ContentBlock]) -> None:
    if content:
        messages.append({"role": "assistant", "content": content})
        last_results.clear()


def add_results(results: list[ToolResultBlockParam]) -> None:
    if last_results:
        messages.pop()
    for result in results:
        last_results[result["tool_use_id"]] = result
    messages.append({"role": "user", "content": list(last_results.values())})
```

`add_response` appends only non-empty content and then empties the dict. `add_results` removes the previous results message if the dict has entries, updates the dict, and appends one `user` message built from its values. At the bottom of each iteration that handled tool calls, call `add_response` and then `add_results`.